`quickdesign spy add`, which registers a brand in QuickDesign's Spy Brands library, takes exactly one input. In order of preference it can be a numeric Facebook page ID, a Facebook page URL (`https://facebook.com/<slug>`, `fb.com/<slug>` or `m.facebook.com/...`), or a Meta Ad Library URL, which should be avoided for now. The numeric ID ranks first because it skips the Playwright probe that QuickDesign's BFF backend uses to resolve slugs and goes straight to the Meta API.

```bash
quickdesign spy add 258418472728406
```